**Q: I'm new to this. When the code search comes back with a list of ICD-10 results, how does the skill have Claude choose one? What if the top hit looks wrong?**

Under the icd10-cm-skill in Anthropic's anthropics/healthcare repository, Claude is told to take the first result from the ICD-10 Codes connector's `search_codes` tool whose description matches the clinical note's wording. Being at the top of the list is not enough. A result is not a match if its type, laterality (which side of the body) or complication status contradicts the note, as when the description says "Type 1" and the note says "type 2." In that case Claude moves to the next result or refines the query once. The skill also limits the hunt: Claude should not page through more than the top few results.